Anthropic's infringement-triage skill, in the ip-legal plugin of the claude-for-legal repository, addresses inadvertent disclosure and reverse engineering within its trade secret misappropriation analysis. For inadvertent disclosure it asks two questions: was the disclosure made by a person with a duty, and did the recipient know or have reason to know of the breach? Reverse engineering is treated as a defense only if the means were lawful, and Claude is told to flag whether reverse engineering is plausible on the facts.